During code review, Aiko spots that a teammate's logging function records both identifiers from the reply that comes back after a Skill is removed through the Claude API. The teammate kept both in case they ever differ, and even added a warning that fires on a mismatch.

The comparison is unnecessary. The Claude API's Delete Skill endpoint (`DELETE /v1/skills/{skill_id}`) returns a `DeletedSkill` object in which `id` always has the same value as `skill_id`. The `id` field is deprecated, and `skill_id` is the one to use instead:

```json
{
  "id": "skill_01JAbcdefghijklmnopqrstuvw",
  "skill_id": "skill_01JAbcdefghijklmnopqrstuvw",
  "type": "skill_deleted"
}
```

Aiko can ask for the mismatch warning to be dropped and for the log line to read only `skill_id`, which holds the ID of the deleted Skill.